A quiz grading script hunts through paragraphs with regular expressions to find which option Claude chose. The author wants a single letter back.

On Claude Opus 4.5, a prefill does this in the Messages API. A prefill is an `assistant` message placed last in `messages`, which Claude continues. Ending it right before the letter makes the letter come first, and `max_tokens` of `1` stops the response there. With the `ant` CLI:

```bash
ant messages create \
  --model claude-opus-4-5-20251101 \
  --max-tokens 1 \
  --message '{role: user, content: "What is Latin for ant? (A) Apoidea, (B) Rhopalocera, (C) Formicidae"}' \
  --message '{role: assistant, content: "The answer is ("}'
```

The response's `text` is `C`, and `stop_reason` is `max_tokens` because output ends after one token. Longer answers need a higher `max_tokens`. Only non-retired Claude 4.5 and earlier models accept a prefill, and Claude Opus 4.5 is deprecated on Anthropic-operated platforms.